A library-cataloguing assistant unlocks its full setup for a new institution the instant approval lands, provided all four capabilities read as on. It usually works, but now and then the step fails and succeeds when rerun a little later.

The timing is normal for Enterprise Frontier Safeguards (EFS) on Claude Platform. After Anthropic approves a customer that the platform marked for EFS, the features `data_retention_exemption`, `cmek`, `storage`, and `human_review_exemption` usually become `active` within seconds, though it can take a few minutes. The setup step should retrieve the user profile again with `GET /v1/user_profiles/{id}` over those minutes before reporting a failure.

The overall status can't stand in for the four checks, either. A feature can turn `inactive` while `programs.efs.status` (`Programs.Efs.Status` in C# and Go) remains `active`, so the assistant should read the `status` of each feature it depends on under `programs.efs.features`.